**`maximumBytesBilled` in BigQuery**

`maximumBytesBilled` is a field in the `configuration.query` object of a BigQuery query job, and it works as a hard cap. The job fails rather than exceed the value. The reference file of the bigquery-api skill, in Anthropic's claude-tag-plugins repository, calls it "A cheap guardrail." Its sample configuration writes the value as a quoted string:

```json
"maximumBytesBilled": "1000000000"
```